**Waiting for a Claude Message Batch to complete (Python)**

A Python script that must hold off until a Message Batch has finished can check the batch periodically and pause between checks. The code below waits one minute each time through `time.sleep(60)`. It stops once the batch reports `"ended"`, the status meaning that all requests have finished and results are ready. The Python SDK method that fetches the fresh status from the Message Batches API on each pass is `client.messages.batches.retrieve`.

```python
import time
import anthropic

client = anthropic.Anthropic()
MESSAGE_BATCH_ID = "msgbatch_01HkcTjaV5uDC8jWR4ZsDV8d"

while True:
    message_batch = client.messages.batches.retrieve(MESSAGE_BATCH_ID)
    if message_batch.processing_status == "ended":
        break
    time.sleep(60)
```